A small analytics startup keeps its infrastructure on Google Cloud. The one person who handles IT has a project, a preferred region and a credentials file on disk, and she wants the Claude desktop app to use Vertex AI with them.

Claude Desktop on 3P (third-party) takes these values through managed-configuration keys that begin with `inferenceVertex`. The project goes in `inferenceVertexProjectId`, which the app calls "GCP project ID". The region goes in `inferenceVertexRegion` ("GCP region"). The location of the file goes in `inferenceVertexCredentialsFile` ("GCP credentials file path"). A fourth key, `inferenceVertexBaseUrl`, holds the "Vertex AI base URL".

All four belong to the Connection category and also work with the Admin Console. Unless a label in a key's entry says otherwise, she can use an MDM (mobile device management) profile, the local configuration file or a bootstrap server.